Artists at an animation studio work from three countries and ask rendering questions in one Slack channel. A pipeline developer wants to save a rule from Python so Claude replies in the asker's language.

The Claude Tag API, a beta for Claude Enterprise organizations, configures Claude Tag, Claude as a Slack teammate. Its `slack_channels.create` method takes a `slack` object with `workspace_id` and `channel_id`, plus a `settings` object, and returns the channel. The channel ID comes from the channel's details in Slack.

```python
import anthropic

client = anthropic.Anthropic()

channel = client.beta.organization.claude_tag.slack_channels.create(
    slack={"workspace_id": "T01ABCD2EFG", "channel_id": "C05HJKL6MNP"},
    settings={"instructions": "Answer in the language of the question."},
)
print(channel.id)
```

If the channel is already set up, the request replaces the settings it sends and keeps the others. Here, any instructions stored on the channel earlier would be overwritten.